My Java code only checks `block.codeExecutionToolResult()` when hunting for files that Claude generated. Is that the whole story, or is there somewhere else to look?

There is a second accessor, and you should check both. In a non-beta response from the Anthropic Java SDK, the other route starts at `block.bashCodeExecutionToolResult()` and goes down in steps:

1. Call `block.bashCodeExecutionToolResult()` on the content block, and name the result `r`.
2. Call `r.content().bashCodeExecutionResultBlock()`.
3. Call `.content()` on that result block.
4. Read `.fileId()` from each entry.

Keep your existing `block.codeExecutionToolResult()` check alongside this chain. All of it applies to responses from `client.messages()`, since generated files are a non-beta feature.